Attendees of the Long-Running Agents station at Code with Claude 2026 were meant to have something to take home, and a GitHub repository was built for that role. Anyone picking it up should expect example ingredients to adapt, because it does not offer a turnkey harness. As an event demo, it receives no maintenance, and contributions are not accepted. The repository carries the title "Harness Primitives for Long-Running Claude Agents" and lives at anthropics/cwc-long-running-agents.